Restart counts keep climbing on the fresh pods at a language-learning startup, where a release was supposed to connect Claude to the lesson-content server. The developer doesn't know which container's output to read.

For an MCP tunnel in Claude Enterprise on Helm, the new pod's status decides. With `Init:Error` or `Init:CrashLoopBackOff`, the `check` container has the answer:

```bash
kubectl -n mcp-tunnel logs <pod> -c check
```

A certificate error there leads to the causes of `tls handshake failed`. Any other error names a value, which the developer corrects before applying the change.

With plain `CrashLoopBackOff`, the developer reads two logs:

```bash
kubectl -n mcp-tunnel logs <pod> -c tunnel-client --previous
kubectl -n mcp-tunnel logs <pod> -c mcp-proxy --previous
```

Again, the fix is correcting the named value and applying the change. This is urgent, since old pods serve only until they restart. Research preview tunnels need release 3.0.0 or later.